Preparing a briefing for her minister, a public-sector IT director needs an example of a government that has used AI to check its own systems for security holes. Examples from private technology companies won't persuade her audience; she needs a peer.

The Government of Alberta is that example. An Anthropic article dated July 6, 2026, titled "Government of Alberta uses Claude to find and fix cybersecurity vulnerabilities across government systems," reported that Alberta had been using Claude Code for this purpose. According to Anthropic, the Government of Alberta ran Claude Code with both Opus and Sonnet models.

The work Anthropic described had three parts: reviewing the government's systems, finding vulnerabilities in them, and fixing those vulnerabilities. In her briefing, the director can cite Alberta as a government that, as of July 2026, had been applying Claude Code across review, discovery, and repair.